**What a model reply record contains**

The record of a model reply, kept by a self-hosted Claude Managed Agents server, contains IDs and no conversation content. With single sign-on, it also contains people's identifiers, which can be email addresses. The server keeps one for each model reply, by default for 45 days, and deleting the session doesn't remove it. An administrator can use a record to find the session and the people behind a reply.